# Design note: automating the Claude Desktop SSH time limit on Linux hosts

**Scope.** Provision `/etc/claude-desktop-ssh/settings.json`, which limits how long a Claude Desktop remote server (the host process that the app connects to) and its Claude Code engines run with no connection. Connecting devices need Claude Desktop 6.6395.0 or later.

**Write procedure.** Run as root, here for 60 minutes. Changes must retain the `rm -f` line and the `-T` option.

```bash
install -d -m 0755 -o root -g root /etc/claude-desktop-ssh &&
rm -f /etc/claude-desktop-ssh/settings.json.new &&
printf '%s\n' '{"unattendedLimitMinutes": 60}' > /etc/claude-desktop-ssh/settings.json.new &&
chown root:root /etc/claude-desktop-ssh/settings.json.new &&
chmod 0644 /etc/claude-desktop-ssh/settings.json.new &&
mv -fT /etc/claude-desktop-ssh/settings.json.new /etc/claude-desktop-ssh/settings.json
```

These commands are not used where another account owns the folder or has been able to write to it. There the whole folder is replaced.

**Placement.** The file and every folder above it are root-owned, readable by other accounts, and not writable by them. They live on the machine's own disk or in the container's image, never on a network share. If SSH logins start in a container, the target is that container's own `/etc`.

**Rollout.** Notify users, then trial on a host with nobody else's work running. Setting or lowering the limit stops, within two minutes, each remote server that has already been unconnected for longer than the new limit. Its engines end and their running turns are lost.

**Failure modes.**
- *Invalid file* (value, ownership and mode, or file system): remote servers start no new engines until root repairs it. Each keeps the limit that it read earlier, or just the 30 days if it read none.
- *Remote server killed outright*, for example when memory runs out: no limit applies afterward. Idle engines under it exit within seconds, and an engine in mid-turn continues until that turn ends.